# Decision guide: continue or exit a Claude tool loop on Amazon Bedrock

A tool use loop sends messages to Claude, stores the response in the history and then has one decision to make: run tools and call Claude again, or stop. The deciding input is the stop reason, which states why Claude ceased generating. Values that can come back include `"tool_use"`, `"end_turn"`, `"max_tokens"` and `"stop_sequence"`.

**Is the value `"tool_use"`?** Continue. Run the requested tools, add their results to the conversation and send the updated messages to Claude.

**Is it `"end_turn"`?** Exit the loop.

**Is it `"max_tokens"`?** Exit the loop. This value reports that the output limit was reached during generation.

**Is it `"stop_sequence"`?** Exit the loop. Claude met a stop sequence, and that sequence was one you supplied.

Only one value keeps the loop going, so the Python check needs a single comparison rather than a branch per value. In this snippet, `result` is the dictionary returned by your own chat helper, with `response["stopReason"]` stored under `"stop_reason"`:

```python
if result["stop_reason"] != "tool_use":
    break
```

A loop written as "break when the value is `"end_turn"`" would behave differently: it would carry on into tool handling after `"max_tokens"` or `"stop_sequence"`, although neither value is a request for a tool.

**Does the decision change with more tools?** No. The check asks whether Claude wants a tool, not which tool it wants. An application can grow from one tool to several and keep the same loop, which copes with any mix of tool requests and direct responses.